**Sending only the new turn in a multi-turn conversation**

Resending the full history on every call to Claude's beta Messages API can be avoided by letting the server keep the conversation state. The first request asks for state to be held under its response `id`, and a later request names the previous response's `id` and includes just the latest messages. Responses look the same as before. This server-held state is called a Thread, controlled by the `thread` parameter with the types `create` and `continue`.

```json
"messages": [{"role": "user", "content": "Can you explain LLMs in plain English?"}],
"thread": {"type": "continue", "previous_message_id": "<previous response id>"}
```